An IT administrator named Viktor guessed where Claude Code keeps its tool server settings, created `~/.claude/mcp.json`, and filled it in carefully. The `/mcp` panel still reported `No MCP servers`.

His path was the problem. Claude Code takes MCP (Model Context Protocol) server definitions from two files: `~/.claude.json` and `<project>/.mcp.json`. It doesn't read paths such as `~/.claude/.mcp.json`, `~/.claude/config/mcp.json`, `~/.claude/mcp.json` or `%APPDATA%\Claude\mcp.json`, so servers written there never show up.

For a server he wants across all his projects, Viktor runs `claude mcp add --scope user`, which writes to the `mcpServers` key in `~/.claude.json`. For a project-scoped server, he edits `.mcp.json` at the project root. On Windows, `~/.claude.json` is `%USERPROFILE%\.claude.json`, and when `CLAUDE_CONFIG_DIR` is set in the shell, the file is `.claude.json` inside that directory.